**Q: Doesn't Anthropic's life sciences guide require a person to verify every single AI output?**

It doesn't. In the governance framework of Anthropic's Enterprise AI Transformation Guide for Life Sciences, this question belongs to quality standards, which set review requirements and accuracy thresholds. Those standards define when outputs need human verification and when they can proceed. The guide does list making consequential decisions without human review as a use that usage guidelines should prohibit. A neighboring component, compliance protocols, meets regulatory requirements across jurisdictions, from GDPR to FDA regulations and Good Practice (GxP) standards.